**What's the best way to split a research project between me and Claude? I assume there's one recommended setup.**

There isn't a single best setup, according to AI Fluency for Scientists, the beta course on Claude Academy. It describes five roles you can take:

- You at the front: you frame the question.
- You in the middle: you keep the one step where your judgment matters most.
- You at the back: you review the finished work.
- You running the system: you watch results and improve the workflow.
- You calibrating the system: you review the hardest cases and explain the errors.

The right role depends on the work and on where your judgment matters most. Whichever one you pick, you are still accountable for the work.